**Claude in Chrome**

Claude in Chrome is Anthropic's browser extension. It lets Claude work in the user's own Google Chrome or Microsoft Edge, using the tabs and sign-ins already present there. In Claude Desktop on third-party (3P), turning it on lets Claude open and work in tabs in the user's browser during tasks and Code sessions. Model requests continue to go to the organization's inference provider. On 3P, the extension is available only to organizations managed from the Enterprise Admin Console.